An operations engineer at a language school does most of his work in a shell. Today he has a welcome message saved as a `.tsx` file, and he wants to send it and look through the logs without leaving the terminal. The `resend-cli` skill, part of the Resend plugin in the Claude plugin marketplace, operates the Resend platform from the terminal. It sends emails, and that includes React Email `.tsx` templates, which are sent with this flag:

```
--react-email
```

His welcome message is such a template, so that flag applies. The skill also manages domains, contacts, broadcasts, templates, webhooks, API keys and logs, which covers his second task. To get `resend-cli`, he adds the Resend plugin from https://claude.com/marketplace/plugins/resend using "Add to Claude".